In the `ant` CLI, `ant beta:worker run` starts the worker (the process that runs a session's tools) inside a container dedicated to one session. Operators who run their own workers for a self-hosted Claude Managed Agents server use it for everything except a local experiment. A spawn script is one way to launch each container. The usual self-hosted sandbox setup needs three edits on such a server. Keep `ANTHROPIC_ENVIRONMENT_KEY` out of the container, give the container the work item's secret instead, and point `ANTHROPIC_BASE_URL` at a server address that works from inside the container.